An internal auditor, Wen, reconstructs what Claude Code did on build machines by reading traces. One afternoon a session touched dozens of files, yet the trace shows only some of the calls. The session had Code Mode on, the experimental Claude Code feature in which Claude writes JavaScript that makes many tool calls in one step.

The gap is a known risk. After such code makes many calls, OpenTelemetry spans can be lost if Claude Code exits right away or if the collector falls behind. Spans alone are therefore the wrong record to audit from. Wen asks the platform team to export OpenTelemetry events as well and bases her audit on those events. Events can go missing too, so the team runs a collector that responds quickly and accepts large requests.